A newly created Claude for Government routing rule sits last in its list, and since the first match wins, an administrator who wants it to take priority has to move it up afterward. Creating it means selecting a match type if it is a sign-in rule, then a value and a target organization, and finishing with **Add rule**. Deleting a rule takes two steps: click **Remove** beside it, then confirm.